A person or a team working in RingCentral Team Chat may want AI to take over administrative chat tasks, to help them catch up when a discussion moves quickly, or to make collaboration more efficient. Those users are the stated audience for a Claude marketplace plugin that connects Claude to that chat workspace. The plugin is called RingCentral Chat, and it is currently offered as a Beta connector.